A Claude Enterprise organization's default can advance to a newer version of the same model even when an admin picked it by hand. Advance notice of the date appears on the Models page, and an organization that prefers to stay put is able to opt out of that particular update. This behavior belongs to the "Choose a specific model" option found under Default model in Organization settings > Models.